**What is a `container_upload` block, and how does it connect an uploaded file to Claude's code execution?**

It's a content block in the user message that points to a file stored through the Files API, so Claude's code execution tool can analyze it. Three steps are needed: upload the file, reference its ID in a `container_upload` block, and include the code execution tool in the Messages API request. In the Python SDK, the upload returns an object whose `id` becomes the block's `file_id`:

```python
from pathlib import Path
import anthropic

client = anthropic.Anthropic()
file_object = client.files.upload(file=Path("data.csv"))

response = client.messages.create(
    model="claude-opus-5-6",
    max_tokens=4096,
    messages=[{
        "role": "user",
        "content": [
            {"type": "text", "text": "Analyze this CSV data"},
            {"type": "container_upload", "file_id": file_object.id},
        ],
    }],
    tools=[{"type": "code_execution_20250825", "name": "code_execution"}],
)
```

The text block beside it carries your instruction.